To see what a finished run looks like, with the rulebook filled in and the inventory, diff report and parity scripts in place, a reader of the Claude Code Migration Kit can open `examples/`, which contains one complete example run. For evidence from the kit's own test runs, the place to look is `RUN-NOTES.md`, the file where those receipts are kept.

```
examples/        a complete example run — filled-in rulebook, inventory, diff report, parity scripts
RUN-NOTES.md     receipts from this kit's own test runs
```